**Q: Can Claude see the errors and warnings PyCharm marks in my code? If so, does it get the whole project's problems in one go?**

Claude can read them, one file at a time. The Claude Code JetBrains plugin offers a read-only tool, `mcp__ide__getDiagnostics`, that returns the IDE's inspection diagnostics, meaning the errors and warnings shown in the editor. A single call covers a single file. That file is the one Claude specifies, or the file in your active editor when Claude doesn't name one. Claude gets diagnostics by calling the tool; Claude Code doesn't request them from the plugin on its own after edits.